Requests to try new AI tools reach Hannah, office administrator at a refugee language school, by email, hallway chat and sticky note. She has no single record of who asked for what, who has finished training, or which exceptions were granted.

An Excel workbook created by Claude can be that record. In Claude Academy's "Generate an AI policy" example, Claude produces an implementation workbook that works together with the Word policy document. Its tabs cover use case requests, risk assessment, training tracking, vendor evaluation, compliance monitoring with a quarterly review schedule, and a policy exception log. It includes data validation dropdowns, conditional formatting that highlights risks, working formulas for scoring, frozen headers for navigation, and an executive dashboard summarizing governance status.

Hannah can ask Claude for such a workbook when the school requests its AI policy, then use it as the implementation and tracking tool.